A law school clinic supervisor would like a place to browse AI helpers that someone has already gathered for legal work, so that she does not have to search GitHub project by project. The Legal Builder Hub plugin, in Anthropic's claude-for-legal repository, includes two such collections from Lawvable among its default watched registries, the GitHub collections of community skills that it browses.

The first, awesome-legal-skills, is a curated list of AI agent skills for legal work, at `github.com/lawvable/awesome-legal-skills`. The second, agent-skills, is a curated collection of agent skills for legal work, at `github.com/lawvable/agent-skills`.

Both Lawvable registries come pre-configured in the plugin's default allowlist, alongside lpm-skills, and the maintainers say they have reviewed all three. The supervisor searches watched registries with `/legal-builder-hub:registry-browser [query]`.